**Am I right that Claude can't send a payment through the Orla connector, even if I ask it to?**

Yes. The Orla connector for Claude cannot move money. Payments, transfers, card details and fraud verdicts are not offered at the connector's address at all, so, as Orla puts it, "there is nothing for it to be refused." Orla does have those tools, but it keeps them behind a separate door, with a human signature in front of them. Through the connector, Claude can read the queue of payments waiting for that signature, and it has no tool there for sending one.